**Claude platform features outside every data handling arrangement**

*Short list, please: what's excluded from both ZDR and HIPAA?*

Among the platform features used with the Claude Messages API, these qualify for neither zero data retention (Legacy ZDR or the beta Enterprise Frontier Safeguards ZDR) nor HIPAA readiness:

- Agent Skills
- Batch processing
- Files API
- MCP connector
- MCP tunnels (research preview)
- Programmatic tool calling
- Dynamic filtering, for both web search and web fetch

Don't count on the API to block them. Under either ZDR arrangement, data that one of these features handles falls outside the arrangement and follows that feature's documented retention policy. With HIPAA readiness enabled, keep protected health information (PHI) out of all of them.